A product manager at a recipe app signs in at her terminal to adjust the meal-planning agent through Terraform. She can read the agent, but the Claude API refuses her change.

Her role is the likely cause. With the Anthropic Terraform provider, a login acts with the role of the person who signed in. Creating, changing or destroying agents, deployments, vaults, vault credentials or environments for Claude Managed Agents takes at least a developer role. A lower role, such as user or billing, allows reading those resources and no changes.

The developer role can be held in either of two places: the organization, or the workspace that the login acts in. In that workspace, Workspace Limited Developer also counts. She therefore doesn't need an organization-wide role; a developer role in the recipe app's workspace is enough to update `anthropic_beta_agent`, which calls a beta API.